A recruiter's agent chats with applicants and also reads the documents they upload. The developer maintaining it has guarded the chat box against people trying to give the agent rogue instructions, but she has not thought about text hidden in a file.

Both routes are forms of prompt injection. Phase 4 of the workflow in Anthropic's "Zero Trust for AI Agents" guide says defenses must address direct attacks through user input and indirect attacks through external data sources. It compares the need to input sanitization for databases.

In addition to escalation triggers and scope limitations, the guide names three measures that greatly reduce the risk. Input isolation treats all natural-language inputs as untrusted, including uploaded documents. Constitutional classifiers are AI-based systems that scan prompts and responses for manipulation attempts. Limiting attack surfaces restricts who or what can interact with the system.